**Where organization analytics live in the Rust SDK**

Organization activity data is list-only in the Anthropic Rust SDK: each request is a `GET` beneath `/v1/organizations/analytics/`, and each awaited result is a `Page`. No analytics resource offers create, retrieve, update or delete. You choose the kind of data by choosing the accessor, which can be `artifacts()`, `skills()`, `plugins()`, `connectors()`, `users()`, `summaries()` or the nested `apps().chat().projects()`. All seven are chained after `client.organization().analytics()` and followed by `list`.

```rust
// params: ProjectListParams
client.organization().analytics().apps().chat().projects().list(params).await;
```